# Questions from a team new to Claude Tag

**Claude Tag was added to our Slack channel. How do we see what it runs here on a standing basis?**

Ask it. Any person in the channel can post this message:

```text
@Claude what triggers do you have set up in this channel?
```

The reply lists the channel's scheduled jobs and watches.

**Who can have one of them turned off?**

Anyone in the channel can ask Claude to disable one.

**Where can we read what Claude has saved about our workspace or channel?**

Memory files hold what Claude has saved. Open the **Channels** tab under **Claude's access**, open the page for the workspace or channel, and choose **View memory files** from its **⋯** menu if that item is listed. Each workspace has memory files, while a channel has them when it has memory of its own.

**A saved entry is wrong. Who can change it?**

An Owner of the Claude organization can. The **Memory** tab of the Activity page in admin settings shows the memory files of each scope, meaning each workspace or channel, and Owners can edit or delete entries there.

**What is the full list of places where Claude Tag can be audited?**

There are five: the Activity page in admin settings, the memory files of workspaces and of channels with their own memory, the attribution on each action in a connected tool, the audit log of each connected service, and session transcripts. Transcripts are read through the Compliance API on the Enterprise plan.